# Checklist: before a C# backup tool restores Claude Tag domain entries

A backup tool saves a Bundle's domain entries, its allow and block rules for hosts, and later writes the saved values back as updates. It uses the Anthropic C# SDK with the Claude Tag API, which is in beta and offered to Claude Enterprise organizations only. Confirm each point before enabling restores.

- [ ] **The restore body is trimmed.** A saved entry includes `ID`, `BundleID`, `ReadOnly`, `CreatedAt`, and more. The update carries `Match` and `Action` and nothing else.
- [ ] **`Match.Condition` is dropped.** The API returns this condition field (`match.condition` in JSON) but can't set it, so it stays out of the update. An entry that has a condition is read-only.
- [ ] **Flagged entries are skipped.** Saving an entry whose `ReadOnly` is `true` works, but updating or deleting it produces `400` with `domain_read_only`.
- [ ] **The skip test reads the right signal.** It checks the boolean `ReadOnly` (`read_only` in JSON, `ReadOnly` in Go too, `readOnly` in Java and PHP). The **Read-only** label in claude.ai describes an entry's allowed methods, and Claude Tag read-only mode is a separate feature. Neither is related to the flag.
- [ ] **Skipped block entries aren't recreated as plain blocks and called equivalent.** Some read-only block entries may really require approval: the API presents such an entry as a block, and it refuses requests like one. No response field identifies them, so the backup can't record which is which.
- [ ] **The restore log lists skipped IDs.** Each begins with `apr_`, and the list shows operators what the tool left untouched.